The sound engineer at a concert venue is supposed to get a phone alert whenever the stage-plot agent needs sign-off. The alert fires only when the agent goes quiet, and lately some requests sit unanswered while the agent still shows as working.

In Claude Managed Agents (beta), three event types can need a confirmation: `agent.tool_use`, `agent.mcp_tool_use`, and `agent.custom_tool_use`. The marker is an `evaluated_permission` value of `ask` on the event. If the agent has workflow runs open or the session has async tools, such a call can wait while the session stays `running`, so `session.status_idle` is the wrong trigger.

The venue's app should send the alert when one of those three events arrives with `ask`, then reply with a `user.tool_confirmation` event carrying that event's ID in `tool_use_id` and a `result` of `"allow"` or `"deny"`. An allowed custom tool call also needs the client to run the tool and send a `user.custom_tool_result`.